Benchmarking is a common use case of Claude for Financial Services. It means comparing performance and valuation metrics across competitors, and the product does it using data from multiple providers. Claude reaches financial data providers through Model Context Protocol (MCP) connectors, which require valid licenses for the providers involved. Claude for Financial Services is built for research and analysis, not investment advice.